# Briefing for an engineering manager: scope and effort of a self-hosted sandbox

You asked how much work it is to let our Claude Managed Agents agent run its tools on our own servers.

**What we would be adopting.** Today the agent's tools execute in Anthropic-managed cloud sandboxes, which is the default. A self-hosted sandbox, meaning an environment whose config is `{"type": "self_hosted"}`, brings tool execution, files and network egress to hardware we control. Anthropic would still run the agent and would still receive tool inputs and outputs. The feature is in beta, under the header `managed-agents-2026-04-01`.

**What we would not be adopting.** Self-hosted Claude Managed Agents is a separate offering that runs the whole service on the customer's infrastructure. The names are easy to confuse, and the retention terms differ. Managed Agents is ineligible for zero data retention (ZDR) unless it is self-hosted Managed Agents under Legacy ZDR. Session transcripts persist until we delete them.

**Code to write.** The environment worker, the process that serves the environment's queue, comes prebuilt for the Claude API: in the `ant` CLI and in the Python, TypeScript and Go SDKs. Sandbox providers including Cloudflare, Daytona and Modal publish platform guides of their own. On Claude Models on Google Cloud (Anthropic managed), we would instead write a worker that calls the Environments Work endpoints.

**Tasks, in order,** for the Claude API with the `ant` worker and our existing agent ID:

1. Create the self-hosted environment.
2. Generate its environment key in the Claude Console.
3. On the worker host, export the key and the environment ID, then install `ant`.
4. Start `ant beta:worker poll`.
5. From a developer's machine, read the queue stats and confirm that `workers_polling` has reached 1 or more.